# How to list a Bundle's Slack attachments with Terraform

The Anthropic Terraform provider, installed from the source address `anthropics/anthropic`, is in public beta, so breaking changes may require updates to a configuration. One of its data sources, `anthropic_beta_claude_tag_bundle_targets`, reads the Bundle Targets of a given Bundle. A Bundle Target is a record of one Slack channel or Slack workspace that the Bundle is attached to.

**Step 1: Find the Bundle's identifier.** The data source has a single required argument, `bundle_id`, a String. Bundle identifiers start with `capp_`.

**Step 2: Decide how many results to fetch.** The optional `max_items` argument is a Number that caps how many items are fetched. Leaving it out, or setting it to 0, fetches every item.

**Step 3: Declare the data source.**

```hcl
data "anthropic_beta_claude_tag_bundle_targets" "example" {
  bundle_id = "capp_..."
  max_items = 20
}
```

Here `"capp_..."` stands in for a real Bundle identifier, and the block asks for at most 20 Bundle Targets.

**Step 4: Read the results.** The fetched Bundle Targets appear in `items`, a read-only list of attributes. Every entry carries five String attributes: `created_at`, which is the time the Bundle was attached, along with `id`, `slack_channel_id`, `slack_workspace_id` and `type`.

```hcl
output "bundle_targets" {
  value = data.anthropic_beta_claude_tag_bundle_targets.example.items
}
```

Because `items` is read-only, a configuration reads it and does not set it.